The union type of the Claude Ruby SDK is `Anthropic::UnionOf[T1, T2]`, and it maps to `anyOf` in the JSON schema used for structured outputs, the feature that makes Claude's reply follow a schema. The member types go inside the square brackets, and the whole expression takes the type position of a field in an `Anthropic::BaseModel` subclass.

```ruby
class QuizAnswer < Anthropic::BaseModel
  required :answer, Anthropic::UnionOf[String, Float]
end
```

For this class, `answer` is described by an `anyOf` over the two types.